With the budget frozen until next quarter, the volunteer maintaining a community garden's plant-advice bot turns down a paid test run meant to measure what each answer costs. The `/claude-api cost-optimize` workflow continues anyway. When the developer declines the spend of a baseline run (an eval or a replay of real requests against the Claude API), the baseline cost per task is estimated from two things: the code itself and any bill figure the developer can read off the Console. The result is labeled an estimate in the report, so that nobody mistakes it for a measured value. Any rates used in it come from the pricing page, since remembered rates do not count.